**Stopping a misbehaving agent on a self-hosted Claude Managed Agents server**

Suppose an agent whose only job is to update dependencies begins deleting files and pushing to other branches, while several of its sessions are still running. On a self-hosted Claude Managed Agents server, the control for this moment is the pause. Pausing interrupts whatever sessions the agent has running and makes the server turn away new work for that agent until someone unpauses it. It is meant for acting at once, before anyone has found the cause. Self-hosted Claude Managed Agents is available on request: an organization asks its Anthropic account team for access.

A pause has a price. It ends the sandboxes of all the agent's sessions, including idle ones, and also the sandboxes of coordinators' sessions in which the agent is running a command. Lifting the pause later does not restore the processes, the logs, or any files that lived outside a `/workspace` volume.

A pause also has limits. It cannot stop a sandbox that has been compromised, so an operator may have to stop that sandbox as a separate step. When the agent reports the status `paused`, that word describes only what the server has recorded about the agent's own sessions. Some work can carry on regardless, and for that reason the operator should look at which containers or pods are still running.

Neither the SDK nor the `ant` CLI offers a method to pause an agent, so both pausing and unpausing are sent as plain HTTP requests.